# Worked example: mapping Claude's clicks onto a 2560x1440 display in Python

A Python driver built on `BetaAbstractComputerToolset20260801`, the beta SDK class for Claude's computer use tool, controls a 2560x1440 display and returns 1280x720 screenshots. Both sizes have the same aspect ratio, and the driver uses 1280x720 for the entire session.

Suppose Claude calls `left_click` with `coordinate` `[640, 360]`. That pair is a pixel position in the screenshot, and the SDK delivers it to the driver exactly as sent. It marks the center of the image, so the driver must find the matching point on the display:

```python
from anthropic.tools import ToolError

SCREENSHOT_SIZE = (1280, 720)
DISPLAY_SIZE = (2560, 1440)


def to_display(coordinate: list[int]) -> tuple[int, int]:
    x, y = coordinate
    width, height = SCREENSHOT_SIZE
    if not (0 <= x < width and 0 <= y < height):
        raise ToolError(f"[{x}, {y}] is outside the {width}x{height} screenshot")
    return x * DISPLAY_SIZE[0] // width, y * DISPLAY_SIZE[1] // height


def to_screenshot(x: int, y: int) -> tuple[int, int]:
    width, height = DISPLAY_SIZE
    return x * SCREENSHOT_SIZE[0] // width, y * SCREENSHOT_SIZE[1] // height
```

**Outbound.** `640 * 2560 // 1280` is 1280 and `360 * 1440 // 720` is 720, so the click lands at `(1280, 720)`. Every `coordinate` and `start_coordinate` goes through `to_display()` before the driver acts, and a `zoom` `region` is scaled by the same factor.

**Inbound.** If Claude then calls `cursor_position`, the display reports `(1280, 720)`. `to_screenshot()` applies the inverse ratio and yields `(640, 360)`, the value the driver should report.

**Nothing to convert.** A click or scroll that omits `coordinate` happens at the cursor.

**Out of range.** For `[1300, 200]`, x is past the screenshot's width, so the function raises `ToolError` with the text `[1300, 200] is outside the 1280x720 screenshot`. Clamping the point to the edge would produce a click at a spot Claude never picked.